**Our old federation rule only has `workspace_id` set, and we never had to add the service account to that workspace. I assume the same goes for a rule that uses `workspace_ids`?**

That assumption doesn't carry over. A Claude API federation rule (`BetaFederationRule`) mints an OAuth access token for its target, scoped to a single workspace where the rule is enabled. Whether membership matters depends on how the rule is enabled.

For rules enabled via `workspace_ids` or `applies_to_all_workspaces`, the target service account must be a member of the workspace that the token is scoped to. The default workspace is covered already, because the service account is implicitly a member of it. Rules carrying only the legacy `workspace_id` binding do not enforce the membership requirement, which explains what you saw with your older rule.